The 30-minute request cutoff is specific to Claude Models on Google Cloud (Anthropic managed): a request on that platform can end once it has run for half an hour. The API's server timeout, which is how long it works on one request, defaults to 60 minutes, so the cutoff can arrive first. For Resumable Messages (beta, header `resumption-2026-10-08`), the consequence is that such a request carries no resumption token, the value a follow-up request sends to continue the turn. A `server_timeout_minutes` value between 15 and 29 lets the turn pause earlier.